**Authenticating the Meeting SDK with a 24-hour token**

Twenty-four hours is the lifetime of the token that authenticates a bot's Zoom Meeting SDK in the Zoom plugin's meeting-bots guide. The token has type "JWT", an issued-at time of now, an `appKey` claim holding the key and a `tokenExp` claim holding the expiry, and it carries an HS256 signature made with the secret. Stored in `m_jwt`, it is handed to the SDK, after which the bot waits for a callback:

```cpp
AuthContext ctx;
ctx.jwt_token = m_jwt;
m_authService->SDKAuth(ctx);
// Wait for onAuthenticationReturn callback
```

The function that creates the token is named `generateJWT`.